**Did the call arrive under the right agent?**

Server-side records answer this question. After a Claude Managed Agents session calls a tool on an MCP server, open that server's logs or dashboard, if it has any, and look for the call under the agent you intended. The check is part of testing a `wag` credential, which lets an agent use its own identity through workload authorization grants (beta). Don't reach for the validation endpoint for OAuth credentials here, as it doesn't support this credential type.